At Ingrid's company, outbound traffic from developer tools passes through one shared server that the network team runs. She administers Claude Code there and must send its AWS-billed requests through that server too.

Claude Code on Claude Platform on AWS, the Anthropic-operated Claude API with AWS authentication, supports this with `ANTHROPIC_AWS_BASE_URL`. Setting it to the address of a corporate proxy or LLM gateway replaces the URL that Claude Code would otherwise compute from the AWS region. It goes alongside the provider switch and the workspace ID:

```bash
export CLAUDE_CODE_USE_ANTHROPIC_AWS=1
export ANTHROPIC_AWS_WORKSPACE_ID=wrkspc_01ABCDEFGHIJKLMN
export ANTHROPIC_AWS_BASE_URL=https://anthropic-proxy.example.com
```

Claude Code sends its requests to that URL with the same workspace and authentication headers it normally uses. Ingrid's question for the network team is therefore whether the proxy forwards those headers unchanged, because any gateway that does so works.